**Aren't Amazon Bedrock and Claude Platform on AWS the same thing?**

*I've been treating "Claude on AWS" as one product. For a Korean-language project that might use Managed Agents, does it matter which name is on our account?*

It matters, because these are separate offerings with different APIs listed for Claude's multilingual support:

| AWS offering | Messages API | Managed Agents |
| --- | --- | --- |
| Claude Platform on AWS | Available | Available |
| Amazon Bedrock | Available | Not listed |
| Amazon Bedrock (bedrock-runtime) | Available | Not listed |

Each Available entry covers all models. Korean through the Messages API is therefore covered on any of the three. If the project uses Managed Agents, Claude Platform on AWS is the AWS offering where multilingual support is listed for that API.